A personal trainer wants the proposals and reports that Claude makes for him to look like they came from his studio. Restating his look and preferences with each request would be tedious.

The Claude for Small Business plugin stores this through its `brand-style` skill, which sets and updates the owner's brand look and output preferences. Once they are set, every page and document the plugin produces follows them automatically, so he has no need to repeat himself. One way to supply the brand is to paste a link to his website, from which the skill captures it. Because the skill handles updates as well as first-time setup, he can use it again when the studio's look changes.